Marcus maintains an open-source library that keeps its guidance for coding agents in `AGENTS.md` files. He wants to find where Claude Code records whether it reads those files, but a search of his settings for a top-level key on the subject finds nothing.

The choice belongs to a built-in plugin. In Claude Code, built-in plugins store their options under `pluginConfigs`, the same key that holds non-sensitive options for installed plugins, and their plugin IDs carry an `@builtin` suffix. The **Project instructions** setting, which controls whether Claude Code reads `AGENTS.md` files, is stored at this path:

```
pluginConfigs["cc-plugin-agents-md@builtin"].options.instructionFiles
```

The key has user or managed scope, so Marcus should check `~/.claude/settings.json` or his organization's managed settings. An entry in the library's project or local settings would be ignored. Before v2.1.285, this plugin's ID was `agents-md@builtin`.